If an individual seat limit and an organization-wide cap both exist, the cap set at the organization level takes precedence. If an employee belongs to more than one group, an org-wide setting decides which group's limit applies to that person. Both rules are part of the spend controls that administrators use to govern Claude Cowork, where spend limits are assigned by group.